Claude Code runs plugin `command` sources in the background, and although these are local commands, they are able to set off dependency installs. For that reason they fall under the same switch that cuts nonessential network traffic. If such background runs have stopped, check whether the environment variable `CLAUDE_CODE_DISABLE_NONESSENTIAL_TRAFFIC` holds a non-empty value, since any such value, including `0` or `false`, halts them.

```bash
echo $CLAUDE_CODE_DISABLE_NONESSENTIAL_TRAFFIC
```